**Q: I heard Anthropic's Code w/ Claude 2026 event had a talk about controlling how much Claude thinks. What was it called, and can I watch it?**

That session is titled "The thinking lever," and it is part of Anthropic's Code w/ Claude 2026 event. Its listed topics are thinking budgets, effort levels, and the tradeoffs involved across three measures: cost, latency, and quality. The description presents these topics as parts of one question for developers, namely how much Claude should reason for a given task.

You can watch it. The session's page on claude.com has a "Watch recording" option, and the address is https://claude.com/code-with-claude/session/ldn-the-thinking-lever.